The `write-email-copy` skill, included in the Claude marketplace plugin Email Design & Copy - Automations.app, writes or rewrites the text of an email. It covers subject lines, preheaders, headlines, body copy and calls to action, matching the language and tone of a supplied brand. The plugin's listing says to choose it for cases such as copy-only work or editorial polish.